**My understanding is that any attestation overrides a failing automatic check. So once someone attests, the Compliance API Security posture `rating` flips to `passed`, correct?**

No. On an automatic control whose check fails, only an accepted risk that is in effect changes `rating` to `passed`. The other cases stay `failed`:

- With no attestation, `status` is `failed` or `review`.
- With a Failed attestation in effect, `status` is whatever the automatic check gives.
- With a Completed attestation in effect, `status` is `failed`, even where the check itself gives `review`.

In all three, `attestation` is `null`. The Completed case is probably where your impression comes from: the Security posture page shows that control as Passed, while the API response rates it `failed` and never shows the attestation.